**After weeks of clean runs, axt-verify now fails every new Access Transparency event because the inclusion proof doesn't reproduce the root hash. Has our log been tampered with?**

Check your release first. `axt-verify`, Anthropic's open-source verifier for the transparency log (beta), exits `1` when an event's inclusion proof fails to reproduce the signed root hash. A release unable to rebuild a leaf version, the byte identifying which fields a log entry commits to, reports this for every event whose leaf has that version.

If all new events fail together and you are behind on releases, copy the state file, retain that copy and the output, then run the newest release against the original `--state` file. Treat it as a security finding if you were already current or the failures survive the upgrade.